Imagine asking a current Claude model, such as Claude Haiku 4.5 or a Claude 4.6 or later model, to read a bug report, identify the cause, and then draft a reply. Since the order matters, the prompt should present the three steps as a numbered list or bullet points. It should also state the format of the reply and any constraints on it. These models respond well to explicit instructions of this kind, and Anthropic's name for the principle is "Be clear and direct."